Birds have natural intelligence that tool use amplifies, and FutureHouse saw a likeness to its own AI agents, so it adopted a bird-themed naming convention. The same theme supplied the name of the open-source framework and environment that manages complex research workflows and coordinates how those agents interact with scientific tools. FutureHouse calls it Aviary.